**Seeing how an organization uses Claude Code**

An administrator who deploys Claude Code has several ways to observe usage and cost. Most of them depend on the API provider, meaning the service through which Claude Code authenticates and is billed: Claude for Teams or Enterprise, Claude Console, Amazon Bedrock, Google Cloud's Agent Platform, or Microsoft Foundry.

Usage monitoring is available on all providers. It exports data about sessions, tools, and tokens through OpenTelemetry, so it works for a subscription customer and a cloud customer alike.

The analytics dashboard exists in two versions with different contents. Teams and Enterprise organizations open claude.ai/analytics, which reports adoption and contribution metrics and includes a leaderboard. Claude Console organizations open platform.claude.com/claude-code, which reports usage and spend for each user.

A Teams or Enterprise administrator who wants per-user usage and spend numbers reads them from the spend report in the organization's analytics settings. Organizations on a third-party cloud find spend in that cloud's own tooling: AWS Cost Explorer, GCP Billing, or Azure Cost Management.

Programmatic reporting delivers per-user usage and cost data over an API. Enterprise organizations call the Enterprise Analytics API. The Claude Code Analytics API is the one for Console organizations.